**Q: We secured our MCP app with a static bearer token. That should be fine for a directory listing, shouldn't it?**

It won't be. According to the `build-mcp-app` skill in Anthropic's `mcp-server-dev` plugin, static bearer authentication is for private deployment only and blocks listing. Directory submission of an MCP app requires either OAuth or an authless setup (`none`), so you would need to switch to one of those.

Authentication is not the only requirement the skill names. A submission also needs `annotations` on the tools and 3–5 PNG screenshots. The skill's example tool shows annotations in this form:

```typescript
annotations: { title: "Pick Contact", readOnlyHint: true },
```

For the checklist, the skill refers to its file `references/directory-checklist.md`.